During a security incident, a Claude Enterprise administrator may need to cut off an account's active sign-ins before deciding whether the person should be removed. The Claude Admin API offers a beta operation for this, also suited to lost or stolen devices: the member is signed out on every browser and device but remains a member. One side effect deserves attention, which is that sessions in the person's other organizations and on any individual plan end too, because the action covers their whole Claude account. With a `write:members` key, call `POST /v1/organizations/users/{user_id}/sign_out`.